The sample rubric in the hiring-screener skill, part of Anthropic's Small Business plugin, covers a commercial service tech role at a made-up company. Its omissions are deliberate: it has no degree requirement, no "professional appearance" item, and no minimum-years figure that would exclude a strong two-year tech. The example illustrates that everything listed should be something the owner would defend out loud to the person who was not hired.